Human Design, an interface design plugin in the Claude plugin marketplace, states its coverage in one line at the end of its description: "Sites, web apps, desktop, iOS, Android and stores." By the listing's account, then, the plugin is not limited to the browser. It extends to desktop and to two named mobile platforms, and stores appear as their own category.